Field inspectors for a wind farm operator often work without signal. Their tablet app queues messages and, once back online, sends the whole backlog to an agent session in a single call. After the backend moved to self-hosted Claude Managed Agents 0.20.0, long offline shifts began ending in a `400` error while short ones synced normally.

The cause is a cap that a client written for 0.18.0 may not respect: in 0.20.0, one request can send at most 50 events. Anything larger is rejected with `400`.

The app needs to split its queue into batches of 50 events or fewer. A backlog of 120 events, for example, becomes three requests carrying 50, 50 and 20 events. Teams that are still on 0.18.0 can make this client change before their maintenance window.